**First week with the Anthropic Python SDK. Which methods give me org-wide token and spend history, and what do the results look like?**

You want the Usage and Cost Analytics API, currently in beta. `client.beta.organization.analytics.usage.list(...)` calls `GET /v1/organizations/analytics/usage`, which reports token counts by type. `client.beta.organization.analytics.cost.list(...)` calls `GET /v1/organizations/analytics/cost`, which accepts the same filters, dimensions, and time buckets. Dimensions sit in `row.group`, and metrics sit in `row.usage` or `row.cost`.

```python
client = anthropic.Anthropic()

rows = client.beta.organization.analytics.usage.list(
    starting_at="2026-09-01T00:00:00Z",
    ending_at="2026-09-08T00:00:00Z",
    group_by=["model"],
)

for row in rows:
    print(f"{row.group.model}: {row.usage.total_tokens}")
```

Change `usage.list` to `cost.list` and print `row.cost.amount` for spend. Claude Console organizations authenticate with an Admin API credential, and Claude Enterprise organizations use a key with the `read:analytics` scope.